**Ending all of a user's sessions at once**

An organization owner in Claude for Government can close a person's open browser sessions and their sessions in Claude apps on every device in one step. The effect is limited to current sessions, so someone whose account has not been deactivated is free to sign back in afterward. To do this, open the **…** menu on the person's card on the **Users** page and choose **Sign out everywhere**.